One Claude Code error points to an archived workspace:

```text
Claude Code has been disabled for your organization. Contact your organization administrator.
```

It means an admin archived your Console organization's Claude Code workspace. Without that workspace, Claude Code can't create an API key for your Console sign-in. Recovery begins with an admin contacting Anthropic support to turn Claude Code back on.